**Matching work to an effort value in Claude Code**

Short, scoped jobs where latency matters and intelligence is not the concern fit `"low"`, the least reasoning. Cost-sensitive work that can give up some intelligence in exchange for fewer tokens fits `"medium"`. A balance between token usage and intelligence is `"high"`, and deeper reasoning at a larger token spend is `"xhigh"`. These four strings are the values that Claude Code accepts for `effortLevel`, the settings key that supplies a default level to models lacking a saved one.

```json
{
  "effortLevel": "high"
}
```